A law school clinic that takes cases in several areas of law needs a separate set of intake questions for each one. Claude for Law School Clinics, the legal-clinic plugin in Anthropic's claude-for-legal repository on GitHub, organizes these questions as templates, keeping a single file per practice area the clinic handles. The `/client-intake` skill is what they are kept for, and their location is `legal-clinic/skills/client-intake/references/intake-templates/`.